A developer building an expense-analysis tool has been pasting whole spreadsheets into the agent's prompt as text. She wants the agent to open the real file and work on it, as a script would.

Claude Managed Agents (beta) handles this in two steps. First she uploads the spreadsheet through the Files API, which returns a file ID. Then she mounts that file in the session's sandbox, the environment in which the agent reads and processes files. In Python:

```python
file = client.files.upload(file=Path("data.csv"))

session = client.beta.sessions.create(
    agent=agent.id,
    environment_id=environment.id,
    resources=[
        {"type": "file", "file_id": file.id, "mount_path": "/data.csv"},
    ],
)
```

The upload stores the file, and the mount puts it where the agent can reach it. Amazon Bedrock is the exception to this flow, since sessions there get files without the Files API.